**Tracing meeting scope errors back to their Zoom MCP tools**

A missing-scope error that names `meeting:read:search` was seen in testing when the Zoom MCP tool `search_meetings` was called. An error naming `meeting:read:assets` or its admin form `meeting:read:assets:admin` came from a different tool, `get_meeting_assets`. Both pairings are reported in the table of exact scope errors that the partner-built Zoom plugin keeps in its `zoom-mcp` skill's error reference.